Obscure, delisted or DeFi-wrapped tokens often have no price data, and TRES Finance pricing queries signal this with an empty object, `prices: {}`. An empty default result is followed by retries against `COINMARKETCAP`, then `CRYPTO_COMPARE`, `REGULAR_FLOW`, `COINBASE`, `BINANCE` and finally `KRAKEN`, each passed in the request's `apiSource` field. Should every one fail, the user is told and asked for a manual price, with an approximate figure suggested when Claude knows the token, as with BUSD-pegged tokens ≈ $1.00. This fallback order belongs to the tres-cost-basis skill of the TRES Finance plugin for Claude Code.